Main instructions at the top level, supporting guides beside them and code in a subfolder: that is one way to arrange packaged expertise for Claude. In a PDF example, the guide to filling forms is `FORMS.md`, the detailed API reference is `REFERENCE.md`, and the utility script has the path `scripts/fill_form.py`. The main instructions go in `SKILL.md`. All four files sit inside `pdf-processing/`, a sample directory for an Agent Skill on Claude Platform.